A colleague at a logistics firm tells Emeka Lin, who maintains internal tooling, that she is unsure about her membership in one of the company's Claude workspaces. Emeka wants to look up that single person and has no need for the whole roster.

Get Workspace Member, part of the Claude API's beta organization endpoints, is the call for this:

```
GET /v1/organizations/workspaces/{workspace_id}/members/{user_id}
```

The path identifies the member with two values. `{workspace_id}` names the workspace, and `{user_id}` names the person. Emeka needs both before he can build the request: the ID of the workspace she mentioned and her user ID. If he left off the final `{user_id}` segment, the same GET method would call List Workspace Members, which is a separate endpoint covering the workspace's members as a group.